**We're on Google's cloud. I thought Bedrock was the only cloud platform with a Claude Code deployment guide. Still true?**

That isn't the case. Claude Code's references for organizational deployment include a dedicated guide for each of three platforms: Amazon Bedrock, Google Vertex AI, and Microsoft Foundry. For your situation, the Google Vertex AI guide is the one to look at. There is also an enterprise deployment overview, which is listed separately from the three platform guides. All four appear in the reference list on Claude Academy's "Set up and govern Claude Code" page, which covers deploying Claude Code across an organization.